An aquarium supply store's assistant, written in Go on Claude Opus 5.6 (`"claude-opus-5-6"`), has a lookup tool for fish care sheets. The tool's output is currently flattened into one string, and the shop cannot show customers which sheet backs an answer.

A tool result is the content an application sends back after running a tool that Claude called. The Claude API lets that result contain `search_result` blocks, the same blocks for retrieved text that a user message accepts. Each care sheet becomes a block with an origin, a title, the text and citations enabled. In the Anthropic Go SDK, those fields look like this:

```go
&anthropic.SearchResultBlockParam{
    Source:    "https://fish.example.com/care/neon-tetra",
    Title:     "Neon tetra care",
    Content:   []anthropic.TextBlockParam{{Text: "Keep neon tetras in a group."}},
    Citations: anthropic.CitationsConfigParam{Enabled: anthropic.Bool(true)},
}
```

Cited text comes back in the citations of the response's text blocks:

```go
for _, block := range response.Content {
    switch variant := block.AsAny().(type) {
    case anthropic.TextBlock:
        fmt.Println(variant.Text, variant.Citations)
    }
}
```